**Which AI Governance Legal Skill Fits the Task? A Decision Guide**

The questions below point to four skills in AI Governance Legal, a plugin in the Claude marketplace.

**Do you need a record of where each AI system stands under the EU AI Act?** Use ai-inventory. It works per system and tracks a risk tier along with a role. Prohibited, high-risk and limited are among the tiers. The six roles are provider, deployer, importer, distributor, authorized representative and product manufacturer.

**Has practice moved away from the written AI policy?** Use policy-monitor, whose purpose is keeping the policy current with practice. Its weekly sweep looks for policy drift in saved AI impact assessments (AIAs), triage results and vendor reviews. If the concern is instead a new AI practice that someone has proposed, the same skill accepts a direct query about it.

**Is one setting in your AI governance practice profile out of date?** Use customize. This guided skill changes one thing, such as a use-case registry entry, an escalation contact or the risk posture. It spares you from re-running the whole cold-start interview, the process by which the plugin learns your AI governance practice.

**Are you working for more than one client or on more than one engagement?** Use matter-workspace. Its file-management logic holds each client's or engagement's context apart from all the others. The actions for matter workspaces are new, list, switch, close and detach, the last of which is practice-level.